Timing explains one common 403 `permission_error` on `GET /v1/compliance/activities`, the Activity Feed of the Claude Compliance API. If an administrator created a Claude Console Admin API key during a period when the Compliance API was not enabled for the organization, the key authenticates but is refused. What it lacks is the scope `read:compliance_activities`, which Admin API keys created under that condition do not carry.